A newly hired controls engineer wonders why the plant chose a scheduled export for its ERP data, and where that reasoning was written down. If the planning ran through the custom-connector skill in Claude for Manufacturing, the place to look is the connection plan, which Claude is told to save at this path:

```
connector-output/connection-plan.html
```

It is an internal document and a single file, saved over the last run's. For each system it holds the tier decision record, listing every rung of the access ladder and the call that checked it, or "not checked" and why. It also records what was ruled out, the sources, and the proposed field mapping. Claude names the path in its reply, which lets the reply lead with the decision. When there is no way to write a file, Claude prints the plan in the reply below the comparison.